**HIPAA status of MCP tunnels?**

*The MCP servers stay inside my own network when I use a tunnel. Does that make the feature HIPAA eligible?*

It doesn't. MCP tunnels on Claude Platform are not eligible for HIPAA. A tunnel connects a workspace to private Model Context Protocol (MCP) servers, and its two components, the cloudflared connector and Anthropic's proxy, do run inside your network. Where those components run does not change the feature's status, which is "Not eligible."

The applicable endpoint for this status is `/v1/tunnels`. Tunnels are also not eligible for zero data retention, and they are in research preview on every model. Under the shared responsibility model, your organization handles all content and traffic that transits the tunnel.